A property management assistant has a calculator tool that runs Claude's code, and the developer has already stopped its output from supplying links. Then the maintenance ticket tool rejects an entry with a message that quotes the input, and a link inside that quote gets opened.

An `"except"` filter in the `url_sources` parameter of the Claude API's web fetch tool removes only the tools it names. Any other client-side tool (one the app runs itself) can also return text Claude wrote, for example in an error message that quotes it. To exclude every client-side tool result as a URL source, set the key to `"none"`:

```json
{
  "type": "web_fetch_20260318",
  "name": "web_fetch",
  "url_sources": { "client_tool_results": { "type": "none" } }
}
```

Legitimate links that appear only in the app's tool results now return `url_not_in_prior_context`. User messages and search or fetch results still count.